# Comparison: what changes how a Resumable Messages turn can pause

Resumable Messages (beta, header `resumption-2026-10-08`) let a long Claude response pause with a resumption token and finish in a later request. The model, the platform and the request's other features all affect this.

| Situation | Effect |
| --- | --- |
| Claude Opus 4.8, or Claude 5 and later, on the Claude API | Supported |
| An earlier model on the Claude API | The request is accepted, but a pause is possible only directly after a server tool call or result |
| A cloud platform | Might support fewer models than the Claude API |
| A strict tool or an output format in the request | Fewer pause points, so a stop may carry no token |
| Tools, message threads, the Message Batches API | Each follows rules specific to Resumable Messages |
| A refusal, or server-side fallback (another model takes over a refused turn) | Covered by a separate set of rules |

Four platforms share one list of fourteen models on the Messages API: the Claude API, Claude Models on Google Cloud (Anthropic managed), Claude Models on Google Cloud (Google managed), and Microsoft Foundry (hosted on Anthropic).

| Family | Versions in beta |
| --- | --- |
| Claude Fable | 5.2, 5.1, 5 |
| Claude Mythos | 5.2, 5.1, 5 |
| Claude Opus | 5.6, 5.5, 5, 4.8 |
| Claude Sonnet | 5.6, 5.5, 5 |
| Claude Haiku | 5.5 |

The rows combine. A request to Claude Haiku 5.5 uses a supported model, yet it still pauses at fewer points once it declares a strict tool.